**Which federation scope to choose for creating a session**

Creating a Claude Managed Agents (beta) session from cURL, with an S3 path or commit SHA in `metadata`, can be authenticated with an access token. Obtaining one starts with setting up Workload Identity Federation, after which the workload trades its identity token for the access token. Keep that token's `ANTHROPIC_AUTH_TOKEN` variable confined to the cURL shell, as it overrides federation settings wherever it is set. During setup, the scope to use is the default one, named `workspace:developer`.